**Q: We spread requests across several accounts, turn by turn. No errors so far on Claude Opus 5.6, so we're fine, right?**

An error-free response doesn't prove that. Thinking blocks from Claude Opus 5.6 work only in the account that produced them or in a linked account. Elsewhere the API drops them, which can affect your application even when no error comes back.

Claude Opus 5.5's thinking blocks aren't tied to an account, so per-turn routing didn't lose them on that model. For Claude Opus 5.6, route by conversation instead: continue each conversation in the account where it started. On the Claude API, "account" means an organization.